**Q: Which Fable and Mythos model IDs can I use if I need Claude's reply to match a JSON schema?**

The feature you want is structured outputs, which makes Claude's response follow a JSON schema sent with the request. Seven models across the two families support it.

Three are Fable models:

- `claude-fable-5-2`
- `claude-fable-5-1`
- `claude-fable-5`

Four are Mythos models:

- `claude-mythos-5-2`
- `claude-mythos-5-1`
- `claude-mythos-5`
- `claude-mythos-preview`

In the Anthropic Python SDK, put one of these IDs in the `model` argument of `client.messages.parse()` and pass your Pydantic `BaseModel` class as `output_format`. The preview model, `claude-mythos-preview`, is supported along with the numbered Mythos versions.